**How do I tell which on-page problems are urgent in an audit from Anthropic's marketing plugin?**

Read the severity column. The `/seo-audit` skill reports on-page issues in a table of this shape:

```
| Page | Issue | Severity | Recommended Fix |
|---|---|---|---|
```

Severity takes one of four levels. Critical marks something directly hurting rankings or preventing indexation. High means a significant impact on SEO performance. Medium is a best practice violation with moderate impact, and Low is a minor optimization opportunity. Every row also names the affected page and gives a recommended fix.